The whole flow of working with and using a full remote agent is the area that one AI engineering company has largely picked as its specialty. Since its CEO doubts that any single product exists for all of software engineering, the company has chosen to narrow in on this one experience. The company is Cognition, which builds the AI software engineer Devin, and the account comes from CEO Scott Wu's conversation with Anthropic.